Importing a complete WordPress site, pushing a WordPress theme or plugin, publishing a static site, or releasing a Node.js app that Hostinger builds can each take one prompt in Claude Code. Static and PHP sites on the Agency Plan are covered as well. These one-prompt deployments are a key feature of Hostinger Connector, a plugin in the Claude marketplace.